**Q: I signed in to a website in the Browser pane during a task in Claude Desktop 3P. Where does that login live, is it mixed with my normal browser, and how do I get rid of it?**

Sign-ins and cookies from the built-in **Browser** pane of Claude Desktop on third-party (3P) stay in the app's own browser storage on your device. They are separate from your other browsers.

Tasks keep them until you click **Clear browsing data** in the pane's menu, so use that command to remove the login. They are also deleted if you sign out of Claude Desktop and the app can't tell from the sign-in who you are, for example with AWS SSO or an API key.